A marketing agency's administrator, Chloé, wants the Slack connector from claude.ai kept out of Claude Code sessions while other connectors stay. She knows only the name shown in the server list, which contains a dot and a space.

That name works in Claude Code's `deniedMcpServers` list. There, a `serverName` entry accepts any non-empty string that has no leading or trailing whitespace, so a claude.ai connector can be blocked by its display name:

```json
{
  "deniedMcpServers": [
    { "serverName": "claude.ai Slack" }
  ]
}
```

The entry blocks the Slack connector listed under exactly that name, and wildcards aren't expanded. Chloé shouldn't treat it as a security control, because a connector's display name can change. Limiting which servers can run takes `serverCommand` and `serverUrl` entries in a managed allowlist.